**Sandbox virtual machine: network origin and endpoint visibility**

The Claude Desktop sandbox in Claude for Government is a local virtual machine that runs shell commands and model-written code for Chat and Cowork. Its network traffic leaves from the device's own IP address. Its processes are a different matter: endpoint security software installed on the device doesn't see the processes running inside the virtual machine.